To find out which set-up Slack workspaces an organization owns for Claude Tag, a caller can request them as a list ordered newest first, where the ordering follows each workspace's `created_at` value. The Claude API serves that list from `GET /v1/organizations/claude_tag/slack_workspaces`, the beta organization operation called List Slack Workspaces.